**Q: We maintain infrastructure with Docker, Kubernetes and Terraform. How would you structure Claude Code plugin skills around those?**

Give each tool its own skill. The component-patterns reference in the plugin-structure skill of Anthropic's plugin-dev plugin calls this tool-based organization, and its example uses those same three technologies. Each directory under `skills/` has a `SKILL.md` plus one folder of supporting material:

- `docker/` adds `references/dockerfile-best-practices.md`.
- `kubernetes/` adds `examples/deployment.yaml`.
- `terraform/` adds `scripts/validate-config.sh`.

The supporting folder differs from skill to skill: a `references/` folder in the first, `examples/` in the second and `scripts/` in the third. The reference recommends tool-based skills for tool-specific expertise, complex tool configurations and tool best practices.